The organization `billing` role on Claude Platform brings the Workspace Billing role with it automatically, and it is the only route to that role, since Workspace Billing cannot be manually assigned. The organization admin role works in a similar automatic way: admins get Workspace Admin in all workspaces. Workspaces are the divisions that separate projects, environments or teams within an organization, and members with either of these organization roles do not need to be added to them one by one.